**Notice on Model Training**

The Notice on Model Training was published by Anthropic with its December 17, 2024 Privacy Policy update, which linked to it. The notice explained how Anthropic's large language models are trained and how personal data obtained from third-party sources may be used in training. It also described how personal data of people who are not registered users may incidentally be processed as part of Anthropic's services, and the privacy rights those people may have. Anthropic updated it and renamed it the Non-User Privacy Policy in 2025.